**Q: I'm new to this and trying to picture it. What would I actually make with Claude Code's artifacts feature? Only dashboards?**

Dashboards are one of the uses Anthropic names, but not the only one. When it announced Claude Code artifacts in beta on June 18, 2026, Anthropic gave four examples: pull request walkthroughs, system explainers, dashboards and release checklists. An artifact is a live, interactive web page built from your Claude Code session's full context, so each of these updates as the session works. A release checklist made this way, for instance, keeps changing while Claude Code continues the session.